**Q: Gateway returns 401 or 404 on Auto mode requests from Claude Desktop, and the turn fails. Why?**

Starting with Claude Desktop v6.28899.2 (2026-11-19), Auto mode requests on Gateway connections in third-party deployments carried session details. These included rules, folder paths, a user name and Git state. If the gateway refused them with a 401 or a 404, the turn failed.

Setting `inferenceGatewayAutoModeServerChecks` to `false` avoided the failure, but only temporarily: it works until Claude Code drops its built-in check. If a Claude apps gateway serves your settings, leave that key out of `gateway.yaml`, since the gateway won't start with it. There, `autoModeEnabled` set to `false` in each policy avoids the check by turning Auto mode off.